renewal-calendar is the name of a skill included in the Ivo plugin for Claude, the marketplace plugin that links Claude with a user's contracts in Ivo. Its job is to build renewal calendars. It sits alongside the plugin's other abilities, which include answering contract questions, comparing terms and retrieving extracted data with supporting quotes.